Asking a Claude Enterprise admin to add your address after a network block won't solve the problem, because admins there can't edit the list of allowed IP ranges. The request has to go to someone with a higher role, in ordinary setup and in lockout recovery alike. For the IP allowlist (beta) in claude.ai, the people who can make changes are owners and primary owners.